**Q: Say I configure srt on Linux with `denyWrite: ["f/x"]`, but `f` is a regular file. My understanding is that `f` itself gets locked read-only. True?**

True. Anthropic Sandbox Runtime (srt) relies on bubblewrap on Linux, which can deny a path only by mounting over it, so a denied path that doesn't exist under a writable directory normally gets an empty mount point. When a file lies above the denied path, as `f` does here, no mount point can be made below it. srt binds the file `f` read-only instead, and that keeps the file where it is.

```
denyWrite: ["f/x"]
```